Subscribers to a podcast-scripting service can flip a switch from short teasers to full episode drafts in the middle of a session. The Go developer needs a larger output allowance from then on and doesn't want to spend an API call on `claude-sonnet-4-6` just to change a setting.

With message threads, the beta feature that keeps the conversation on the server, the SDK helper handles this as an update. An update sends no request, and it applies to every later turn. In Go it is a field assignment:

```go
thread.Params.MaxTokens = 8000
```

Other SDKs use `thread.update(...)`, with C# written as `thread.Update(p => p with { ... })`, Java as `thread.update(b -> ...)`, and PHP as `$thread->update([...])`.

Once the thread has a response, an update can't change `system` or `tools`, because the helper refuses that turn, and the API rejects a change to any fixed field.